At a public health agency, the tenant administrator linked Claude to a document search service under the name `docsearch` and switched off one of its tools. The laboratory's organization owner, Amara, later added her own `docsearch` pointing to the lab's server. She assumed that the tenant's blocked tool would stay blocked for her staff.

Claude for Government does not merge these entries. Both are connectors, links between Claude and a Model Context Protocol (MCP) server. When the same connector name is added at more than one level (tenant, organization or directory group), each member receives only the entry from the most specific level that applies to them. That entry replaces the others as a whole, including its address, authentication, products and tool policy. Lab members therefore get only Amara's `docsearch`, and she must switch the tool off in her own entry if she wants it blocked.